Resending the same body helps with some IP allowlist failures in the Claude Admin API (beta) and not with others. When a different change to the organization was underway, a short pause and a resend is the remedy (409 `ip_allowlist_busy`). When your version is stale, fetch the list and redo your edit on it (409 `ip_allowlist_version_mismatch`). When you pass the per-organization allowance of 60 writes or 300 reads per minute, which includes writes that alter nothing and is separate from other Admin API endpoints, you get 429 and wait as `retry-after` directs.